**What exactly is the benchmark behind Claude's per-language scores? Never heard of it.**

It is Global-MMLU, which extends the MMLU (Massive Multitask Language Understanding) test set to 42 languages. Anthropic's table shows English plus 14 other languages for four models: Claude Fable 5.2, Claude Opus 5.6, Claude Sonnet 5.6 and Claude Haiku 5.5. The scores are zero-shot, and all of them use adaptive thinking at the `max` effort level. Questions that safety classifiers blocked, or that went unanswered, are left out of the scores; for each score, at most 1.7 percent of the questions are excluded. Every figure is a percentage of the same model's English score, so read the table to compare languages within a model, not to rank models.